Rulebooks in a board-game design tool repeat the line "End your turn." dozens of times. To add a new rule, the developer has Claude quote a nearby line and return it with extra text attached, which is clumsy when nothing is actually being replaced.

For pure additions, Claude's text editor tool (`str_replace_based_edit_tool`, used through the Messages API) has the `insert` command. It looks for no existing string. It puts `insert_text` after the line numbered in `insert_line`, where 0 means the beginning of the file:

```json
{
  "command": "insert",
  "path": "rules.txt",
  "insert_line": 58,
  "insert_text": "Draw one card if your hand is empty.\n"
}
```

By contrast, `str_replace` finds its spot through the exact text in `old_str`. Prepending line numbers to `view` results is essential for `insert_line` to land precisely.